Render machines at an animation house already hold the studio's licensed 3D software and terabytes of scene files. The pipeline developer wants an agent built on Claude Managed Agents to run its tools there instead of in Anthropic's infrastructure.

Self-hosted sandboxes are the matching option. A sandbox is the environment in which an agent's tools execute, and self-hosted sandboxes became available for Claude Managed Agents on May 19, 2026 as an alternative to running tool execution in Anthropic's infrastructure. The studio bills through AWS, so a second date matters: self-hosted sandboxes reached Claude Platform on AWS, the Claude API offered with AWS billing and IAM authentication, on May 29, 2026. That release came with new IAM actions and the `AnthropicSelfHostedEnvironmentAccess` managed policy, which the developer should review when setting up permissions.